# Worked example: a clearance triage with no search tool connected

Suppose a practitioner uses the ip-legal plugin from Anthropic's claude-for-legal repository and runs its first-pass trademark skill with no search tool connected:

```
/ip-legal:clearance "APEXLEAF for an outdoor apparel line, planned launch US + EU"
```

**Similar marks check.** After a real search, this part of the memo would list the sources with dates and describe the scope: classes, jurisdictions, exact versus fuzzy matching, and whether a design search was done. Here the template calls for the statement "No database search was run." The memo adds that the triage did not hit TESS, Solve Intelligence, Descrybe, CourtListener, state registries, Madrid/WIPO, or any common law or unregistered-mark sources. It also says that a knockout or full search across those databases is required before any conclusion about availability.

**Adjacent families.** These are groups of substitute words, such as category synonyms or phonetic twins, that are confirmed with the user. A family that could not be swept is listed explicitly as an input to the full professional search and is not silently skipped.

**Conclusion on confusion.** The skill does not conclude. Its template offers three statements: "Similar marks found; attorney confusion assessment required before adoption," "No similar marks found in the databases searched; full clearance required before adoption," and "Factors cut both ways; attorney judgment required." Reporting that no similar marks were found in the databases searched is acceptable only when a real search ran, so that wording does not fit this case.

**Next steps.** With no similar marks found and no search run, the memo requires a full search before adoption and names the databases to search. It also routes the matter to the trademark outside counsel or in-house IP counsel named in the practice profile at `~/.claude/plugins/config/claude-for-legal/ip-legal/CLAUDE.md`.